About the Company is the second part of a job post under the Job Post Structure Guide, which belongs to the job-post-builder skill in Anthropic's Small Business plugin. The guide asks for 3–4 brief, honest, specific sentences covering what the company does, whom it serves and why that matters, with no buzzwords. If the company has a notable milestone, such as funding, growth rate or customer names, the guide says one sentence about it earns trust.